**One refusal, several reports or none**

A dashboard that tallies refusals from idle events can be wrong in both directions for Claude Managed Agents (beta) sessions with async tools. It overcounts when the same refusal is repeated on consecutive idle events, which can go on until the next model request. It undercounts when a thread idles with `end_turn` after a refusal that came without a category or an explanation, because that event omits it; a `requires_action` event would include it. The field to read is `stop_details`, named `StopDetails` in Go and C# and `stopDetails` in PHP and Java.